**Q: I'm new to Zoom RTMS and already have a client object. How do I tell it what kind of video I want to receive?**

Call `client.setVideoParams({...})` on your `@zoom/rtms` client. `@zoom/rtms` is the official SDK for receiving RTMS media, such as audio, video and transcripts, from Zoom meetings, webinars and Video SDK sessions. The RTMS SDK quickstart in the partner-built Zoom plugin (GitHub repository anthropics/knowledge-work-plugins) gives this example:

```javascript
client.setVideoParams({
  contentType: 3,    // RAW_VIDEO
  codec: 7,          // H.264
  resolution: 2,     // HD (720p)
  fps: 25,
  dataOpt: 3         // Single active speaker
});
```

Those settings request raw video encoded as H.264, at 720p HD and 25 frames per second, showing the single active speaker. If you also configure audio, make this call before `setAudioParams`, because the quickstart names that order as the fix for ignored video parameters.